**How big is the Zoom Tasks API? I'm trying to estimate how much work a client wrapper would be.**

According to the endpoint inventory in the partner-built Zoom plugin (Anthropic's knowledge-work-plugins repository), the Zoom Tasks API has 14 endpoint operations spread over 8 path templates. An operation is one method on one path, and a path template is a URL pattern such as `/tasks/items/{taskId}`, which several operations can share. The operations are grouped under 4 tags:

| Tag | Operations |
|---|---|
| Assignee | 3 |
| Collaborator | 3 |
| Comment | 3 |
| Tasks | 5 |

Tasks is the largest group, and the other three tags contribute nine operations between them.